To make a single agent the front door to company systems, the cybersecurity firm Cyera wired up 40 tools, including Notion, Google Drive, Asana, Salesforce and Slack, and added MCP (Model Context Protocol) servers built in-house. How many such servers exist depends on which part of Anthropic's case study is read: a quoted Cyera executive puts the number at "four or five," and the study's summary lists seven. The agent behind all of these connections is Claude Cowork.